# Test plan for a Linked billing refresh client

A service that refreshes customer OAuth tokens for Linked billing (Claude Platform OAuth, in beta) has to react differently to failures that look alike. The right reaction depends on whether the refresh token reached `auth.claude.com` and was used. Simulate each outcome with a stub and count how many times your client sends the token.

| Stub behavior | Expected reaction |
| --- | --- |
| Unreachable, or a connect timeout | A later resend is allowed, because the token never went out |
| `429` with `retry-after` | Resend after at least that wait |
| `429` without the header | Back off, then resend |
| `503` with `retry-after` and top-level `"type": "error"` | Nothing was revoked, so wait and resend |
| `503` with only one of those marks | Handle as any other `5xx` |
| Other `5xx`, or a drop after the request went out | One more send, immediately |
| A `4xx` other than `429` or `invalid_grant` | Resend only after the cause is fixed |
| Read timeout | No resend, because the refresh might still be running |

**Second-request cases.** When the immediate retry returns new tokens, assert that the client stores and uses only those. When it returns anything else, gets no answer or can't leave in time, assert that no third send happens. The customer then needs to link again, as after a read timeout.

**Clock cases.** The server must receive the retry within 30 seconds of replacing the token. Your client can't observe that moment, so it should count from its first send and allow for travel time. If you use Anthropic's full refresh sample, test against its limits: 2 seconds to connect, 10 seconds for an answer, and a second request only within 4 seconds of the first. Also check that your scheduler runs more often than every 10 minutes, because the sample refreshes when the access token has under 10 minutes left.